**Questions and answers on the mail tools in Titan Email**

*What does the plugin claim to do?*
According to its Claude marketplace listing, Titan Email works through an integration named Titan MCP, which lets Claude search and read mail, reply and send on the user's behalf, check availability and book meetings, manage a to-do list, and organize the inbox with labels.

*Will every Titan user have access?*
The listing makes availability conditional. It depends on the user's Titan plan, which varies by provider, and the listing refers users to the documentation for details.

*Which tools search mail?*
Two listed tools have search in their names: `searchMsgs` and `searchThreads`.

*Which tools open messages and threads?*
The plugin lists `getMsgBody`, `getThreads` and `getThreadMsgs` among its tools for reading mail.

*How are folders and labels browsed?*
For folders there are `getFolders` and `getFolderMsgs`. Labels have three reading tools: `getLabels`, `getLabelMsgs` and `getLabelThreads`. With the search and message tools above, that brings the count for searching and reading mail to ten.

*Can new folders and labels be made?*
Yes. Titan Email lists `createFolder` and `createLabel`, and the listing names creating folders and labels among the changes Claude can make.

*What is there for rules?*
Three tool names refer to rules: `createRule`, `getRules` and `getRecurringRules`. Setting up mail filter rules is one of the changes that the listing says Claude can make in a Titan account.